**`e.surface` value `vscode` in a Claude Code mod**

`e.surface` tells a Claude Code mod's `ui.render` hook which app is drawing, and its value is `vscode` for the chat panel of the VS Code extension. What a mod draws appears in that panel with extension version 2.1.299 or later. A session that doesn't fetch feature flags, such as one on Amazon Bedrock, needs 2.1.304 or later.

```javascript
on('ui.render', { component: 'AbovePrompt' }, async ($, e, next) => {
  if (e.surface !== 'vscode') return next(e)
  const { Text } = $.ui.resolve(e)
  return Text({ children: ['Drawn in the panel'] })
})
```